To let a business owner see which message a reply responds to, Claude is instructed to place the original email above each draft and present the drafts singly when the owner asks to review them. The other possible response to the digest's approval prompt, "send all," leads Claude to send the whole set and then report what went out. These two paths are laid down by inbox-manager, a skill that ships in Anthropic's Small Business plugin.